**Q: I'm building the server behind Claude's Inference hooks. Can it signal a deny with a 403, or redirect to another path?**

Neither works. An AI security server for Claude Enterprise Inference hooks has to return every verdict, allow or deny, as HTTP 200 with a valid verdict body. The **Test connection** control reports these failures about the response:

| Result | Cause |
| --- | --- |
| Non-200 status | The server replied with a status other than 200. Redirects aren't followed and count as failures. |
| Unparseable response | The server replied, but the body isn't a valid verdict. |
| Timeout | No verdict came back within the timeout. |

A 403 would show up as "Non-200 status", so put the deny in the verdict body of a 200 response.